**Can I tell from the batch list how many requests in each batch failed or are still running? I'd like to build a small progress dashboard.**

Yes, through the `request_counts` object. In an example response from the Claude API's List Message Batches endpoint (`GET /v1/messages/batches`), each batch in `data` carries `request_counts` with five numbers: `processing`, `succeeded`, `errored`, `canceled` and `expired`.

```json
"request_counts": {
  "canceled": 10,
  "errored": 30,
  "expired": 10,
  "processing": 100,
  "succeeded": 50
}
```

This batch has 100 requests still processing, 50 that succeeded, 30 that errored, 10 canceled and 10 expired. For your dashboard, `processing` covers the running requests and `errored` covers those that ended in an error.